Capacity planning for an e-sports league's match-analysis agent comes down to one decision: how much memory to give the server container so that very long threads survive. A teammate suggests skipping the question and typing a huge number into `limits.max_event_read_bytes`, the setting that caps how many bytes of a thread's events are read into memory.

That shortcut can run a self-hosted Claude Managed Agents server out of memory. The better lever is the container's memory limit, because the default read limit follows from it:

- A 6 GiB memory limit yields a 1 GiB read limit.
- A 10 GiB memory limit yields a 2 GiB read limit.
- The Docker Compose `cma-server` container has no memory limit by default, which yields 512 MiB.

The size matters because a session ends permanently when a turn reads a thread that exceeds the limit.